**Which headers does `GET /v1/tunnels` on the Claude API take, and which one matters for getting access to tunnels?**

List Tunnels accepts three Anthropic headers: `anthropic-version`, an optional string; `anthropic-beta`, an array of beta values; and `anthropic-workspace-id`, an optional string.

The one you can't skip is `anthropic-beta`. The Tunnels API is in research preview, and using it requires that header to include `mcp-tunnels-2026-06-22`. A typical request sends:

```
anthropic-version: 2026-10-21
anthropic-beta: mcp-tunnels-2026-06-22
```

Your API key travels separately, for example as a Bearer token in the `Authorization` header. As a research preview, the Tunnels API may change without a deprecation period.